The default context window in Claude Desktop changed in v2.19675.0 (2026-10-01) for third-party (3P) deployments that connect through a gateway or a custom base URL. It became 1M tokens for Opus 4.7 and later, Sonnet 5 and later, and Fable 5 and later. Before that release, these models used a 200K context window in such deployments unless the user picked the "1M context" option.